For its haunted-mansion game, an escape-room company keeps the narrator in character by writing the first words of every reply itself ("The Butler whispers:"). When the model calls the door-unlock tool, the code pulls out the room name by slicing the input between quotation marks. Both tricks date from Claude Opus 4.5.

Moving from Claude Opus 4.5 or earlier to Claude Fable 5.2 means replacing both. Writing the start of the reply is an assistant prefill, and its job moves to system prompt instructions for `claude-fable-5-2`, for example:

```text
You are the Butler. Begin every reply with "The Butler whispers:".
```

The slicing gives way to a standard JSON parser, such as the one in the language's own library, which reads the tool input so the code can take the room name from the parsed object.